`claude -p` and Python Agent SDK sessions were changed in Claude Code 2.1.285 to start in auto mode, like interactive sessions, when they run on third-party providers or with telemetry off and no permission mode is configured. The `--permission-mode` flag still overrides this. The one-time offer to make auto mode the default permission mode also began to show on third-party providers and with telemetry off, when user settings default to another mode.